A finance officer at a nonprofit notices that one colleague has been paying for an AI assistant and that others now want it too. He asks what an organization gains by settling on a single tool for everyone.

YMCA South Australia went through this sequence with Claude. Its case study says adoption started organically: one team member began using Claude personally, the value became clear quickly, and the use cases expanded. The organization then moved to Claude for Nonprofits, which represented a commitment to consolidating on one tool across the organization. The case study names two effects of that move. It reduced overhead for security, compliance and billing, and it created a cohort of users learning together.